The release process for a co-working space's room booking bot had one check on its sample tool inputs: send a request and see whether the Claude API complains. It didn't, so the developer shipped this:

```json
"input_schema": {
  "type": "object",
  "properties": {"room": {"type": "string", "pattern": "^[A-Z]-[0-9]{2}$"}},
  "required": ["room"]
},
"input_examples": [{"room": "b7"}]
```

The entry `b7` doesn't match the `pattern`. `input_examples` is the optional tool definition field that shows Claude sample inputs, and each entry must be valid against the tool's `input_schema`. The Claude API usually answers an invalid example with a 400 error, but not always. In some cases, a schema containing a `pattern` being one, it skips the check and Claude sees the invalid example.

A successful response therefore proves nothing about the examples. The developer should correct the entry to something like `B-07` and validate every example against the schema independently, for instance in a test.